**Choosing how long idle Claude Desktop sessions stay on a device**

How many days an idle session remains on a person's device before deletion became an admin's choice for organizations running Claude Desktop with their own configured inference provider. Anthropic's changelog reported this on Sep 10, 2026, in an entry aimed at IT and admins. The arrangement it covers is called Claude Desktop on third-party (3P), and the feature is the auto-deletion of idle sessions, which the entry also calls session retention.